Effort is the main control over how much Claude Sonnet 5.5 thinks, and through that it governs quality, latency, and cost. The levels were recalibrated for this model, so a given level doesn't yield the amount of thinking that the same level yielded on Claude Sonnet 5. Developers should run a fresh sweep of effort levels against their own evals instead of carrying over the earlier setting.